Creating an event subscription, reading a user or account event subscription, and unsubscribing an app event subscription all go through one path in the Zoom Marketplace API, and only the HTTP method changes. Creation is a POST (operation ID `createEventSubscription`), retrieval is a GET (`getUserEventSubscriptions`), and unsubscribing is a DELETE (`unSubscribeEventSubscription`). The Zoom plugin's reference file `marketplace-apps.md` gives that shared path as `/marketplace/app/event_subscription`.